**Q: I'm curious what actual builders thought, not only the company. Did Base44's community have opinions on which model to use, and did that change anything in the product?**

It did both. In Anthropic's case study on Base44, the natural-language app builder, the team said that users sharing tips in its Discord kept recommending Claude, especially for UX (user experience) improvements and for getting apps started. One Discord user put it this way: "If I want a UX change, I use Claude." That reinforced the team's choice of Claude Sonnet as the default model. The feedback also informed Base44's architecture, which routes design and UX tasks to Claude automatically.